**Q: Does OilPriceAPI for Claude cover diesel and gasoline too, or only crude?**

A: It covers both fuels. According to its listing in the Claude marketplace on claude.com, the OilPriceAPI plugin, an energy commodity MCP server that supplies tools to Claude, provides live spot prices for Brent, WTI, natural gas, diesel and gasoline, along with 70+ commodities. A spot price is the current market price. One condition applies to that breadth: the listing says demo mode, which needs no API key, has only a limited commodity set, and a free API key from oilpriceapi.com unlocks everything.